**Do finished sessions keep their files when I switch to `closed` mode?**

*We run self-hosted Claude Managed Agents on Kubernetes and plan to move from `publicInternet` to `closed` egress. I assume only active sessions are at risk, and completed ones keep their output. Right?*

No. On an existing install, the switch to `egress.mode: closed` permanently deletes the `/workspace` files of every session, and sessions that have already finished are included. Existing sandboxes stop working after a change to or from `closed`, and replacing them removes their files.

Prepare in this order: let the sessions that are still running finish, then copy out any files you want to keep, from finished sessions as well. After that, remove the earlier sandboxes and run the Helm upgrade with your new values.